**Finishing an incomplete sign-out**

A sign-out of a Claude member may end some things and then fail before it is complete. Whatever was ended by that point is not restored, and resending the same request finishes the rest. The status that calls for this retry is `503`, returned by the Claude API's Sign Out User endpoint (`POST /v1/organizations/users/{user_id}/sign_out`), which is in beta for Claude Enterprise organizations.